Data that stays in storage while no person can view or clear it from the page: an organization's security control attestations in claude.ai can end up in this state. Their fields, such as the value and the control, are kept by Anthropic, and so are the written comments saved with them. The state occurs whenever Security posture is turned off or is not available to the organization.